**To save effort, a teammate suggests reusing our Enterprise Frontier Safeguards account for customer ZDR on Bedrock. Any objection?**

Yes. When an AWS account already serves end customers with Enterprise Frontier Safeguards, choose a different account for zero data retention (ZDR) on Amazon Bedrock. Make that decision while you are picking accounts, before you request access in AWS.

A related rule applies late in the setup, at the step where you set an account's retention mode to `none` so that Amazon Bedrock blocks models that would store requests or responses. If you set up the account, or one of its projects, for Enterprise Frontier Safeguards, ask your Anthropic account team before you change its mode.